Rephrasing the request and calling another model directly solve different problems, so find the cause before choosing. In the Claude API's server-side fallback beta, rephrase when a fallback model also declined, which is the likeliest explanation and shows up as a `fallback_message` entry. Call the model directly, or raise its rate limits, when it was overloaded or rate limited, which shows up as a model name in `recommended_model`. Both signs are found by reading `stop_details` and `usage.iterations` on the refused response.